Suppose a chat app prints the name of the model next to each streamed Claude API reply. A name captured at the start of the stream can be out of date by the end, because a different model may have taken over after text began arriving. Such a mid-stream handover happens with server-side fallback, the Claude Platform beta feature for retrying refusals, so any labeling or logging code needs to detect it.